**Is `scroll_amount` measured in pixels?**

*I treated `scroll_amount: 3` as three pixels and the window barely moved. What unit does computer use mean?*

The unit is scroll-wheel clicks. In the `computer_toolset_20260801` toolset, a request to scroll down three clicks at the point (500, 400) arrives as this `tool_use` block:

```json
{
  "type": "tool_use",
  "id": "toolu_01Yc5h8UmZ2xNv4qA7bP9fRd",
  "name": "scroll",
  "toolset_name": "computer",
  "input": {
    "coordinate": [500, 400],
    "scroll_direction": "down",
    "scroll_amount": 3
  }
}
```

The action is identified by `name`, and `toolset_name` marks it as a computer action. Only `coordinate` is in pixels, specifically the pixels of the screenshots that your application returns. It is optional, and when it's absent you scroll at the current cursor position.